Before adopting Claude Code to refactor a ticketing system for concert venues, a backend developer starts drafting a request for a second no-storage agreement. Her company already has one for its Claude API traffic, and she assumes a coding tool needs its own.

She may not need it. The existing agreement is Legacy ZDR (legacy zero data retention), which stops prompts and responses from being stored at rest after the response returns, except to comply with law or combat misuse. Claude Code is covered by it when run with pay-as-you-go API keys from the Commercial organization that holds the arrangement.

She checks that the key belongs to that specific organization, since ZDR is enabled per organization. The contract terms or the Anthropic account representative can confirm the arrangement. Access through Claude Enterprise falls under a different offering, and productivity data from Claude Code metrics logging may still be retained.